Someone who wants to walk through their hometown in Minecraft, or who asks how to get Google Maps, OpenStreetMap or a real map into it, is making the kind of request that a Pagespool component is described as serving. Wanting a real landmark, street, neighborhood, city or town in the game counts too. The component meant for these cases is real-city-map-design-for-minecraft, included in the Claude marketplace plugin Real City Map Design for Minecraft.